A new hire on the sales team gets an inbound email from a company and needs to find out which colleague handles it before she replies.

Asking "Who owns this account?" sends the account-research skill in the Common Room plugin to two places on the Organization record. The `profiles` property holds linked CRM records. The `cf_*` fields hold CRM and other custom fields, such as owner, stage and ARR. To learn which `cf_*` field is which, Claude finds their IDs with objectType `CustomField`.

For the ownership question, Claude requests `profiles` and the owner `cf_*` field. The skill treats this as a targeted question, so the new hire gets an answer in 1–3 sentences and not a full brief.